**In our chat app, people often fire off two messages before the bot answers, and the conversation opens with a greeting from the bot. Will the Claude Messages API reject a history shaped like that?**

Neither pattern is a problem under the rules Anthropic introduced on October 8, 2024, when it loosened turn ordering in the Messages API. Consecutive `user` messages, or consecutive `assistant` messages, were from then on combined into a single message instead of causing an error. The requirement that the first input message be a `user` message was dropped too, so your bot's greeting can lead as an `assistant` message. Keep the merging in mind: the two quick messages from a person reach Claude as one `user` message.